The team behind a restaurant reservation chatbot wants its staging build to talk to a test server in place of the usual address, and the staging network reaches other hosts only through a proxy. Both settings fit in the constructor of the Anthropic Python SDK's client.

`base_url` changes where requests are sent. The proxy belongs to the HTTP client, so it goes on a `DefaultHttpxClient` passed as `http_client`:

```python
from anthropic import Anthropic, DefaultHttpxClient

client = Anthropic(
    base_url="http://my.test.server.example.com:8083",
    http_client=DefaultHttpxClient(
        proxy="http://my.test.proxy.example.com",
    ),
)
```

If the team prefers to keep the server address out of the code, it can drop the `base_url` argument and set the `ANTHROPIC_BASE_URL` environment variable in staging. Choosing `DefaultHttpxClient` over a raw `httpx2.Client` preserves SDK defaults such as timeouts and connection limits.